After widening her SDK's schema types, Elena finds that a tool result consisting of a plain array still fails to load. Her result type is a string-keyed map, and the SDK's JSON Schema definitions are unchanged.

The implementation guidance of Model Context Protocol (MCP) proposal SEP-2106 (created 2026-01-06) covers both gaps. SDKs need to update the type of `structuredContent`, a tool's structured result, to accept any valid JSON value. They also need to update their JSON Schema definitions so these match the loosened `inputSchema` (arguments), `outputSchema` (result shape) and `structuredContent` types.

In TypeScript the field moves from `{ [key: string]: unknown }` to `unknown`, which is source-breaking for typed consumers. Elena should document this in her release notes, because callers now need a narrowing guard:

```typescript
const sc = result.structuredContent;
if (sc && typeof sc === "object" && !Array.isArray(sc)) {
  const temp = (sc as Record<string, unknown>).temperature;
}
```